**The agentpolicy ledger as state**

The openshell-policy reference in anthropics/claude-quickstarts governs the network access of Claude Managed Agents sessions in NVIDIA OpenShell sandboxes, and its tool, agentpolicy, records every proof, decision, stop and policy change in `state/ledger.jsonl`. The file is state and not a log. Stops, breaker counts, which proposals were decided and which sandboxes agentpolicy made are all read back from it.

For that reason the ledger must never be rotated, truncated or moved. A stop recorded in the lost portion ceases to be in force, and each sandbox whose record disappeared is replaced at its next work item, taking `/workspace` with it. Backing the file up and shipping copies of it is the advised practice.

The kill switch depends on the file directly. `agentpolicy stop` writes one line and prints the ledger it wrote to, so a dispatcher that reads some other ledger does not see the stop. The command should therefore use the dispatcher's own config, and it will not run without a config. Its effect ends at the sandboxes this host's gateway lists: other hosts' pollers, cloud-environment sessions of the same agent and the Managed Agents API are unaffected.

Because the ledger retains every grant ever approved, a deleted rule would be offered again by promote, the step that drafts additions to `policy.yaml`. A destination line in the profile's `revoked.txt` prevents this. Promote then skips grants reaching it under any name or spelling, and proposals for it wait for a person until the line is deleted.

A full disk makes everything that writes the ledger fail, except that `stop` still halts what is running. The README advises a watched, dedicated volume for `state/`, because allowed requests are logged with no cap and each connection to a host no rule names adds a `gateway_draft` line that does not count toward the breaker.